Before a sprint starts, the tech lead of a restaurant inventory app wants every dependency in hand for enrolling a franchise group in Anthropic's safeguards program. So far she has only an API key from a sandbox organization.

Onboarding a customer to Enterprise Frontier Safeguards (EFS) on Claude Platform takes four things:

- An organization that is already set up to offer EFS.
- The newest version of Anthropic's eligibility list, against which customers are matched.
- The matching script together with its instructions, supplied by the Anthropic account team.
- A credential for onboarding calls, with the Developer role or higher.

The credential must come from the organization that carries the customers' traffic. Her sandbox key qualifies only if that organization serves the franchise group, so she should request a credential from the one that does.